**Getting an answer out of a chart or a contract**

A developer who needs to know which month sold best in a chart, or when a contract's refund period ends, can hand the file to Claude. Claude answers questions about both images and PDFs through the Claude API. The way to ask is to build one request that holds the image or PDF along with the text of the question.